Research findings in an advisor's meeting prep doc are meant to appear exactly as they were written, one topic after another in search order, with every citation and link intact. Claude is instructed not to condense two entries into one, shorten them, rephrase them or extend them, and not to attach a "not a recommendation" line. This rule belongs to the pre-meeting skill of Claude for Financial Advisors, a plugin from Anthropic, and it covers the entries that the `claude-for-financial-advisors:research-read` subagent hands back for the doc's research block.